**Q: Added an authorization server in Claude Tag mid-conversation. Existing thread doesn't use it. Fix?**

Threads started after the connection was made pick it up without any action. In a thread that was already running, first ask Claude to use the API and name its host, for example `api.example.com`. If Claude still can't reach it, send this in that same thread:

```text
@Claude !restart
```

Claude then carries on from a fresh session that has your organization's current configuration, including the new authorization server connection. All of this assumes the thread is in a channel where the connection's access bundle applies, since Claude Tag uses the connection only in those channels.